A developer approves a custom tool call in Claude Managed Agents and then finds that the tool never ran. The platform behaved as designed. An allowed call to a custom tool is still the client's to execute, so the handler has a second job after granting permission. When a `user.tool_confirmation` with `result: 'allow'` responds to an `agent.custom_tool_use` event, the client code must go on to run the tool itself.